Add a second person to the alert list of a self-hosted Claude Managed Agents server, and both people get every risk detection email (the alerts about high-risk sessions and paused agents), with each able to see the other's address. That list is the `mail.recipients` setting. When either of them follows a link in the message, it leads to the address configured for the server's console, for example `https://cma.example.com`. The setting that supplies this link target is `console.url`.